Ali Shazal and Matthew Koen, authors of Anthropic's "A guide to the anatomy of effective commerce agents" (September 2, 2026), write that most of what they describe is not about the model. The tools call systems a business already runs, the skills encode procedures it already follows, the evals are its product requirements doc written as tests, and the harness enforces policy it would enforce for any client. When a better model ships, they say, the architecture adopts it as a config change with an eval sweep.